To record that the operational and statistical parts of a draft protocol have been written, Anthropic's clinical-trial-protocol skill (in the anthropics/life-sciences repository) has Claude edit a metadata file at the end of Step 4. The `protocol_status` value becomes "sections_complete", and the `completed_steps` array gains the entry "04-protocol-operations". Both edits go into `waypoints/intervention_metadata.json`, the skill's intervention metadata file.